Three questions show how a Claude Science pilot is going. How long does an analysis take now compared with before, on the same dataset class? How often does a scientist or principal investigator trust a result without re-running it by hand? Can someone else re-run an artifact cold? Champion teams answer them using real lab data, criteria set upfront and weekly check-ins. Anthropic's Claude Science adoption roadmap names the measures cycle time (the most common), keep-rate and cold-reproduce rate.